A web handler written in C# may need Claude API requests to stop after a fixed period, such as 42 seconds, rather than at the default limit. In the Anthropic C# SDK, that period is written as a `TimeSpan` and assigned when the client is built:

```csharp
AnthropicClient client = new() { Timeout = TimeSpan.FromSeconds(42) };
```

If only one call needs the limit, apply it there, with `parameters` as the request's `MessageCreateParams`:

```csharp
var message = await client
    .WithOptions(options =>
        options with { Timeout = TimeSpan.FromSeconds(42) }
    )
    .Messages.Create(parameters);
```

In each case the option being assigned is `Timeout`.